**Q: What ground does `/build-zoom-bot` cover?**

Five areas. The `/build-zoom-bot` skill in the partner-built Zoom plugin for Claude (found in Anthropic's `anthropics/knowledge-work-plugins` repository) lists them as follows:

- Bot architecture
- Meeting join strategy
- Real-time media and transcript handling
- Backend orchestration
- Storage, post-processing, and event flow design

The list runs from how the bot is structured and how it gets into a meeting, through the handling of live media and transcripts, to the backend that coordinates the work. The fifth area groups three topics together: where data is stored, how it is processed afterward, and how events flow through the system.